The JFrog plugin for Claude Code gives agents a way to consume artifacts through Artifactory. In Artifactory, those artifacts are scanned, verified and governed by the organization's own security and compliance policies. The plugin's marketplace listing says it makes this route easy for agents. JFrog is the maker of the plugin, which connects Claude Code to the JFrog Platform.